**Q: In srt's `filterRequest`, `request.url` is exactly what the client sent, isn't it?**

No. In the Anthropic Sandbox Runtime (srt), `request.url` is a parsed URL with dot segments already resolved, so it is not the spelling. The callback's second argument carries `requestTarget` (as spelled), `normalizedRequestTarget` and `requestTargetIsAmbiguous`. While `filterRequest` is set, the target goes upstream byte for byte as spelled, except when `network.ambiguousRequestTarget` is `"normalize"`.

A `#` fragment is cut off first in every mode, while `%23` is data and stays. A target is ambiguous when normalising changes the path it names. These don't count: `//` after the first segment, `%2F`, `;` parameters, dots in the query and an empty query.